Project tags makes tag names and values visible across the whole organization. In an eligible Claude Enterprise organization that uses the feature, everyone can see them, not only the Owner who selects Create tag. Tags are the organization's own codes, such as charge codes or client-matter numbers, that are applied to projects, chats, and sessions in Claude.